In the repository of Anthropic's commerce blueprint, the shopping agent's capabilities are provided as skills and tools. They cover six areas: catalog search, multi-item planning, deep research, personalization, customer care and in-conversation UI. The shopping agent is the customer-facing one of the blueprint's two agents, and it lives inside a company's app or website.